Smart Recording and Meeting Summary are Zoom AI Companion features that the zoom-mcp runbook, in the partner-built Zoom plugin for Claude, asks developers to check before using the Zoom MCP server. The runbook says both should be enabled if semantic search, meeting assets or transcript-rich recording content are expected to be useful. Their settings are in the Zoom web portal under Admin → Account Management → Account Settings → AI Companion.